**Enterprise surfaces that get covered models as they become available**

Access to Anthropic's covered models (Mythos-class models and other designated models of similar capability) depends on prompts and outputs being retained for 30 days. On surfaces where standard retention is already in place, teams receive these models when they become available. Within Claude for Enterprise, the two surfaces in that position are Claude chat and Cowork.